Some build-tool config files grant code execution, and Claude Code 2.1.160 stopped writing them without asking first. Files of this kind include `.npmrc`, `.yarnrc*`, `bunfig.toml`, `.bazelrc`, `.pre-commit-config.yaml` and `.devcontainer/`, among others. From that release, a prompt comes before any such write when Claude Code is running in the mode called `acceptEdits`.